Reserving a truck and assigning a crew to that truck are two tools in a moving company's dispatcher on `claude-sonnet-5-6`. Both sometimes arrive in one Claude Messages API response, and the developer wants to know what to send back when the crew step doesn't finish.

With parallel tool use (several `tool_use` blocks in one turn), a dependent call can end up unfinished by two routes. Each gets a `tool_result` with `is_error: true`.

- **Sequential run:** the truck reservation fails, the code stops, and the crew call never executes. Its result briefly explains that it was skipped.
- **Concurrent run:** the crew call executes before the reservation completes, and it fails. Its result carries the tool's natural error message, and Claude reissues the call on the next turn.

```json
{
  "type": "tool_result",
  "tool_use_id": "toolu_02",
  "is_error": true,
  "content": "Not executed: the preceding reserve_truck call failed."
}
```